A plant with nothing connected can still prepare a supplier request for quote and compare bids by uploading a drawing and pasting in quantities and bids. Where connections exist, Microsoft 365 supplies drawings, specifications, templates and supplier replies, while an ERP (Infor M3 or Oracle NetSuite) supplies purchase-order history, vendor records, usage history and the item master. The Claude for Manufacturing skill that works either way, with a compatibility note beginning "Requires none," is `supplier-quote-request`.